A progress spinner in a furniture retailer's product-description tool turns green too soon. The Java worker stops listening the moment the agent goes quiet, and several descriptions are still unwritten because a tool call was awaiting approval.

Idle does not always mean finished in Claude Managed Agents. A session-idle event carries a stop reason, and `requires_action` means the session is waiting on the client, for example for a tool confirmation. The loop has to keep streaming in that case. With the Anthropic Java SDK, leave only when the reason is something else:

```java
if (event.isSessionStatusIdle()) {
    // requires_action: waiting on you, keep streaming
    if (!event.asSessionStatusIdle().stopReason().isRequiresAction()) break;
}
```

The paused call itself is answered at its own tool-use event, by sending a `BetaManagedAgentsUserToolConfirmationEventParams`. The idle branch only decides whether to go on listening.